**Where's the switch to disable members' personal connectors for Claude Tag in Slack channels?**

There isn't one. No organization setting shuts personal connectors off completely in channels. Claude Tag, the Claude app that works in Slack channels, can use a member's own claude.ai connectors there, for that member's requests and after the member allows it. You can restrict specific connectors for the whole organization, but whatever you leave unrestricted remains a path Claude may use. For a healthcare organization this matters because Anthropic's Business Associate Agreement doesn't cover Claude Tag: put members' remaining claude.ai connectors on your list of tools that must stay free of protected health information (PHI).